**When Claude hands work to a subagent in a cloud session, how much of that shows up in Get chat messages?**

Part of it. For a Claude Enterprise chat that continues in a session in the cloud, the Compliance API's Get chat messages endpoint includes the delegation to the subagent, the result that comes back, and the files and artifacts the subagent creates or sends.

The subagent's remaining tool calls, connector and web calls among them, are found in the remote session transcript. That transcript doesn't mark them as belonging to a subagent. Coverage also thins out one level down: if the subagent runs a skill or another subagent, the calls made inside it are not always returned.